**An early ISO 42001 certification for responsible AI**

ISO 42001 certification for responsible AI was achieved by Anthropic, by the company's own account, as one of the first AI companies to do so. The claim accompanies the statement "AI governance is core to Anthropic's DNA." Both appear in the discussion of the importance of AI governance in Step 1, "Lay the foundation," of Anthropic's Enterprise AI Transformation Guide for Retail.